**The model list says web search is supported, so why was my request rejected?**

*`server_tools.supported` is true for my model, and I took that as a guarantee that web search would work.*

It promises less than that. In the Claude API's beta Models API (`GET /v1/models`), `capabilities.server_tools.supported` is true when the model supports at least one of two server tools, web search and code execution. For web search specifically, read `capabilities.server_tools.web_search`.

That entry has limits too. Both `web_search` and `code_execution` are true when the model supports at least one version of the tool, which may not be the version you sent. Beyond the model, your organization matters: a supported tool can still be rejected for it, for example when an admin has turned web search off.